**Q: My dashboard reads `group_type` from rate limits using the Anthropic Ruby SDK. Should I keep relying on it?**

Plan to move off it. Version 1.72.0 (2026-09-18) deprecated `group_type` on rate limits and added `group`, which comes with a `display_name`. On 1.72.0 or later, read `group` in new code.

Ten days after that, version 1.74.0 (2026-09-28) extended workspace rate limits specifically, adding `include_inherited` and `source`. The two releases give you two thresholds: 1.72.0 is the minimum for `group` and its `display_name`, while 1.74.0 is the minimum for `include_inherited` and `source` on workspace rate limits.